Your bucket's name, shown in one particular spot of the Claude Console, is a result to confirm before production requests reach an Enterprise Frontier Safeguards (EFS) workspace. This applies to the EFS beta on Claude Models on Google Cloud (Anthropic managed). Two outcomes call for contacting the Anthropic account team ahead of real traffic: the entry is absent, or it holds something other than your bucket. Select the workspace on the Workspaces page (https://platform.claude.com/settings/workspaces); the entry sits under **Data retention** and is labeled **Cases, transcripts**.